Priya builds React front ends for a tutoring company and has been asked to add live video lessons inside the existing web app. She wants ready-made React building blocks, and she wants to know where a written guide to them lives.

The Zoom plugin covers this. It is a partner-built Claude plugin kept in Anthropic's knowledge-work-plugins repository on GitHub, under `partner-built/zoom-plugin`, and its web Video SDK skill contains a React Hooks reference at `skills/video-sdk/web/examples/react-hooks.md`. That reference presents the package `@zoom/videosdk-react`, calling it the "Official React SDK that provides custom hooks and components for integrating Zoom Video SDK into React apps."

For Priya, this means session handling, participant lists and media controls come as hooks such as `useSession` and `useSessionUsers`, while video display comes as components such as `VideoPlayerComponent`.